**The `actions` JSON format**

The `actions` array is the core of the format in which the agent emits one-click actions under the Actions Specification (v2) of the Claude Agent SDK email-agent demo. The agent includes a JSON object in its response, and that object holds the array. In the example given to the agent in its system prompt, the entry names a template with `templateId` and adds a `label`, the `params` and a `style`.

```json
{
  "actions": [
    {
      "templateId": "send_payment_reminder_acme",
      "label": "Send payment reminder to ACME Corp for Invoice #2024-001",
      "params": {
        "invoiceNumber": "INV-2024-001",
        "amount": "$5,000",
        "dueDate": "December 15, 2024",
        "daysPastDue": 15
      },
      "style": "primary"
    }
  ]
}
```